Availability of parallel tool use, where Claude may call multiple tools in one response, is rated stable on seven platform offerings:

- Claude API
- Claude Platform on AWS
- Amazon Bedrock
- Amazon Bedrock (bedrock-runtime)
- Microsoft Foundry
- Claude Models on Google Cloud (Anthropic managed)
- Claude Models on Google Cloud (Google managed)